**Q: Someone told me the root-cause skill in Claude for Manufacturing won't correlate data from systems whose clocks disagree. Is that true?**

It is. The `root-cause-capa` skill (CAPA stands for corrective and preventive action) puts sensor history, inspection measurements, maintenance records and prior tickets on one timeline, but it first checks that the clocks in those systems actually agree. When they don't, it refuses to draw a correlation. The skill computes the control charts and the clustering rather than eyeballing them. Its output is a ranked set of candidate causes, each with the evidence against it as well as for it, plus the cheapest test that would settle which cause is right.